An operations lead at a property firm wants an inventory of the company's phone numbers in Zoom, and later perhaps a tool to change their details. The firm also has a sub account for a regional office.

Zoom's classic OAuth scopes, the permissions an app requests, include a Number Management group. The reference in the Zoom plugin for Claude says `number_management_numbers:read:admin` is to view all phone number detail in "Number Management". It describes `number_management_numbers:write:admin` as managing phone number detail there, and `number_management_numbers:read:master` as viewing and managing a sub account's phone number detail, despite the word `read` in its name. These three entries give descriptions but no lists of associated APIs. Going by the descriptions, the inventory fits the read admin scope, the editing tool fits the write admin scope, and the regional office's numbers fit the `read:master` scope.